A recipe-app team wasn't sure whether its earlier release of self-hosted Claude Managed Agents would run on the database that the upgrade had migrated, so it tried starting the old version. The start didn't succeed, and the developer is tempted to keep retrying.

The log settles it. If it contains `cannot downgrade`, the redeploy is over and the way back is to restore a database backup.

* **Kubernetes:** the text appears in the migration log, read with `kubectl -n cma-server logs job/$server-migrate`, where `$server` is the server Deployment's name. Wait for Helm to fail, then skip the remaining redeploy steps.
* **Docker Compose:** after `docker compose up --build -d` fails, run `docker compose logs`, and stop there if the text appears.

An old release that refuses the database leaves it unchanged, so restoring remains possible. A restore loses everything written since the backup started.